Live market data from S&P Capital IQ, Daloopa and Morningstar reaches Claude through Model Context Protocol (MCP) connections in a valuation example from Anthropic's December 2025 article on skills and MCP servers. Pulling that data is the one step of four that MCP performs. A skill does the rest: it picks the data sources to query beforehand, then applies the methodology, formats the output and validates it against compliance requirements. That skill is Anthropic's comparable company analysis skill.